**Q: If we delete a Claude Enterprise organization, its Security posture audit trail gets wiped with it, right?**

It does not. The trail consists of attestation activities, which the Compliance API Activity Feed records when someone makes, changes, or clears a statement about a security control on the Security posture page. Deleting the organization leaves those activities in the feed, which retains activities for 6 years. Activities caused by a person include their user ID, their email address at the time, and the request's IP address and user agent.

What does change is access through the organization's own keys: they stop working when the organization is deleted. If you plan to collect these activities with such a key, do it before the deletion.